**Worked Example: A GitHub Chat App With and Without MCP**

A developer is building a chat interface where users ask Claude about their GitHub data. One user types: "What open pull requests are there across all my repositories?" Answering requires tools that reach GitHub's API, and there are two ways to supply them.

**Approach 1: build the tools in the app's server**

Every tool has two parts, a schema and a function. The developer writes both for `get_repos`, then both for `search_issues`, and continues down the list. GitHub covers repositories, pull requests, issues, projects and much more, so handling all of its features takes a very large number of schemas and functions. The developer writes that integration code, tests it and keeps maintaining it afterward.

**Approach 2: connect to an MCP Server**

Model Context Protocol (MCP) lets the app use a dedicated MCP Server for GitHub, which wraps GitHub functionality and presents it as a standardized set of tools. The parts are then arranged as follows:

- The developer's server communicates in both directions with Claude.
- The developer's server also communicates in both directions with the GitHub MCP Server.
- The MCP Server contains tools like `get_repos()`, with the schema and the function both living there instead of in the developer's server.
- The MCP Server connects directly to GitHub's API and takes care of all GitHub-specific implementation details.

In the second approach the app connects to the MCP Server instead of implementing GitHub support from scratch.